**There seem to be two Bedrock options, and I'm lost. Where do they differ for thinking between tool calls?**

Both Amazon Bedrock and Amazon Bedrock (bedrock-runtime) offer interleaved thinking, Claude's reasoning between tool calls, through the Messages API, but their model lists differ. Only bedrock-runtime lists Claude Fable 5.2, Claude Mythos 5.2, Claude Opus 5.6, Claude Opus 4.6, Claude Sonnet 5.6 and Claude Sonnet 4.6. It is also the only one with the Claude Opus 4.5 beta, which works only with the deprecated extended thinking and the beta header. Going the other way, Claude Mythos 5 is listed only on plain Amazon Bedrock. So bedrock-runtime has the longer list without covering everything that plain Amazon Bedrock has.